A security operations lead, Hana, wants to swap the credential that her monitoring tool uses to read Claude for Government audit events. The last time she replaced one, she cancelled it first, and the feed went quiet until the new one was in place.

Admin API keys, the read-only keys that scripts use, can be rotated without that gap if the steps run in this order:

1. Create a new key at **Settings > Admin API keys** in the organization admin portal, matching the old key's choices under **This key can read**.
2. Switch the tool to the new key.
3. Confirm that data is still arriving.
4. Revoke the old key.

Revoking goes last because it is immediate and irreversible, and the old key's next request returns a 401 error. Matching the choices also matters: a key that reads only one API gets a 403 from the other.